Four tools in one Claude marketplace plugin share the prefix `payment-actions___`. Two of them have names that continue with get: `payment-actions___get_payment_actions` and `payment-actions___get_payment_details`. The other two continue with list: `payment-actions___list_entities` and `payment-actions___list_processing_channels`. These are the payment tools of the Checkout.com MCP, found on the Checkout.com plugin page on claude.com, which describes access to a user's Production account as read-only.